Working out what old code does can be more expensive than writing it again, according to Anthropic, which adds that such code tends to have poor documentation and that its authors have moved on. In Anthropic's account, most modernization programs stall before the replacement system ships, and "Agents change that." This argument introduces the on-demand webinar "Modernizing Legacy Code with Claude Code."